A ferry timetable chatbot routes simple questions to a second Claude model. The shared tool definition works on the main model, but every request to the second one is rejected with a 400 error that mentions callers.

The definition uses `web_search_20260209`, a version of the Claude API's web search tool that defaults to dynamic filtering, meaning search is called from code execution so that results can be filtered first. Models without support for programmatic tool calling cannot use the tool that way. They require `allowed_callers: ["direct"]`, and when it is missing the API returns a 400 error telling the developer to set it. The corrected entry for the second model is:

```json
{
  "type": "web_search_20260209",
  "name": "web_search",
  "allowed_callers": ["direct"]
}
```

The same setting serves any request that should call web search directly, without dynamic filtering.